The `TERMINFO` setting depends on the base of your custom sandbox image for self-hosted Claude Managed Agents workers. It points to whichever directory contains `d/dumb`, the terminal description read by the worker's `bash`. Alpine with `bash` installed uses `/etc/terminfo`. Other bases, such as Debian or Ubuntu, keep the file under `/lib/terminfo` or `/usr/share/terminfo`. The chosen directory appears twice, in the setting and in a `RUN test` line that halts the build when the file is absent. For a base that has the file under `/lib/terminfo`:

```dockerfile
ENV INPUTRC=/etc/inputrc TERMINFO=/lib/terminfo HISTFILE=/dev/null
RUN test -r /lib/terminfo/d/dumb
```